**I like the idea of having Claude do my invoicing through QuickBooks, but I'm nervous about something going out to a client that I haven't looked at. It shows me things before it sends them, right?**

Right. According to its Claude marketplace listing, the Intuit QuickBooks plugin can create and send invoices, estimates and payment links, and it can record bills, expenses and payments, "always with a preview and your confirmation first." An invoice to a client, an estimate or a payment link is previewed and waits for your approval before it is sent. The same step applies to entries it records in QuickBooks Online, such as a bill, an expense or a payment.